Members of a coworking space chat with an assistant that lists free rooms as JSON and books them through a tool. The code acts on whatever content arrives, without asking why the reply ended. The developer is upgrading from Claude Sonnet 5.5 to Claude Opus 5.6.

The reason a reply ended is its stop reason, and it now needs checking first. With structured outputs (schema-shaped JSON) or strict tool use (`strict: true` tools), Claude Opus 5.6 can return `schema_enforcement_failed`. That value is new to code coming from Claude Opus 5.5, 5, 4.8, 4.7, 4.6, 4.5 or 4.1, or from Claude Sonnet 5.5 or 5. After moving to the latest SDK version, the assistant should apply these rules:

- `end_turn` is the only stop reason at which to use a JSON output.
- `tool_use` is the only one at which to run tool calls.
- At `schema_enforcement_failed`, discard the response and retry a limited number of times.